The partial-file exception in the plan brief of the math-proof siege skill covers one case. Normally nothing in a `.partial.md` file, the notes of an engine cut off part-way, is established. If it holds a complete written proof or refutation of the `[GOAL]` claim (the headline goal in the claims ledger), or of an earlier goal, since raised, that the skill's audit rule still covers, the proof counts as "in hand" exactly as if the file were finished. The judge also writes the settled `[GOAL]` line with that query's stem, such as `round3_q2`, as its locator, and the verify queries then decide.